A market-research agent makes many tool calls in a row, and its history keeps growing. On the `anthropic` Python SDK 0.x, a setting on the tool runner condensed that history on the developer's side once it reached 100,000 tokens. The upgrade to 1.x breaks the call.

Version 1.x removed `tool_runner(compaction_control=...)`, which was client-side compaction, in favour of server-side compaction. The server-side feature is a beta, enabled with `compact-2026-01-12` in `betas` and configured as a `compact_20260112` edit in `context_management`:

```python
# Before (0.x)
runner = client.beta.messages.tool_runner(..., compaction_control={"enabled": True, "context_token_threshold": 100_000})

# After (1.x)
runner = client.beta.messages.tool_runner(
    ...,
    betas=["compact-2026-01-12"],
    context_management={"edits": [{"type": "compact_20260112", "trigger": {"type": "input_tokens", "value": 100_000}}]},
)
```

The old threshold of 100,000 carries over as the trigger's `value`, measured in input tokens. The API minimum for that value is 50,000.